**Thousands of reviews, one short answer**

An online store's insights tool answers questions such as "which products average under three stars?" Each review lookup returns pages of text, all of it lands in the conversation, and the model takes another turn after every lookup.

Programmatic tool calling on the Claude API addresses both the bulk and the delay. Claude writes Python that calls the review tool within a code execution container (tool version `code_execution_20260120` or later). The code filters and aggregates the large outputs, or writes them to files, and only the final output enters the context window, the material that the model reads. Here that output is a short list of products.

Latency falls too, because the model is not re-sampled, meaning run again to generate a response, between tool calls inside one code execution.